# Reference sheet: adapting the MCP tunnel leak check to your deployment tool

After a token leak on a Claude Enterprise MCP tunnel, the engineer who runs the tunnel stack builds a list of certificate authority (CA) fingerprints that belong on the tunnel. These defaults hold unless an individual step says otherwise.

| Deployment | Convention |
|---|---|
| Helm | Commands use `values.yaml` and the name `mcp-tunnel` |
| Docker Compose | Commands run in the install's deployment directory |
| Argo CD or `kubectl apply`, Kustomize included | Use the Helm instructions wherever the tool has none of its own |
| An install with another install name | Put that name in place of `mcp-tunnel` in each of its steps and commands, on linked pages too |

**Printed fingerprints.** Print the CA fingerprint once per install of the tunnel. Stopped installs count, and so do installs that share a cluster or host. On Helm, supply each install's own name and cluster context; on Docker Compose, work from its own deployment directory. An added host relies on the CA of its first host.

**Fingerprints from records.** A proxy can use an old CA that the command never prints, so the Owner helps with these additions:

- Add the old fingerprint if a CA was lost, or a CA replacement failed or is unfinished, and a proxy might still serve the old server certificate.
- Add the old fingerprint if an install that has ever connected to this tunnel prints nothing, or prints a value that an Owner can't find under **Certificates** on the tunnel's page.
- Add the new CA's fingerprint if you returned to the old CA and a proxy might still serve a certificate from the new one.

Proxies on added hosts count wherever a proxy might still serve a certificate.